The streaming format an application handles shows which Amazon Bedrock endpoint it uses for Claude. SSE streams (server-sent events) from the Messages API path `/anthropic/v1/messages` come from `bedrock-mantle`, known as Claude in Amazon Bedrock. AWS event-stream encoding, paired with calls to the `Converse` API or the `InvokeModel` API, means the application is talking to the other endpoint, `bedrock-runtime`.